Drawing a who-owns-what diagram for a trivia-night app, a developer gets stuck on the Claude box. The app signs in with Google Cloud credentials and sends requests to `claude.googleapis.com`, so the first draft puts Google in charge of everything.

That host belongs to Claude Models on Google Cloud (Anthropic managed), and the diagram needs three corrections. First, Anthropic operates the Claude API that answers those requests. Second, Anthropic manages the rate limits, so the limits the app lives under on a crowded quiz night are not managed by Google Cloud. Third, the Google Cloud project gets a new Anthropic organization of its own, which deserves a box too.

Google Cloud still appears in the picture: it supplies the credentials, and the charges land on the Google Cloud bill. The three corrections apply only to the Anthropic managed offering, not to Claude Models on Google Cloud (Google managed).